`API Error: 403 Request not allowed` is an error that Claude Code can show after you have logged in. For people on a Claude Pro, Max, or Ultra plan, the thing to confirm is the subscription itself: open claude.ai/settings and verify that it is active. The network is a second possible cause. Corporate proxies can interfere with the API requests that Claude Code sends, so anyone working behind one should review their proxy setup in Claude Code's network configuration.